Two CTOs compare notes over lunch. One wants automated review on her pull requests as soon as possible, while the other already has a cloud agreement and wants model calls to go through it. Anthropic's AI-native SDLC playbook offers a route for each. The managed Code Review service is the fastest start: an admin enables it and selects repositories, which suits the first CTO. The alternative is the claude-code-action, which runs Claude's review in the team's own CI. The playbook recommends it when a team needs control of the pipeline or wants API calls routed through its own cloud agreement, with model calls going through AWS Bedrock, Google Vertex or Microsoft Foundry where needed. The second CTO's situation matches that condition, so the action is his route.